**Effort levels for extended thinking on Claude Sonnet 5.5**

The `effort` value in `output_config` sets how hard Claude Sonnet 5.5 thinks before it answers a Claude API request, and each level has a recommended use:

- `"high"` is the default and the place to start.
- `"medium"` and `"low"` suit requests where latency and cost matter more than depth of reasoning.
- `"xhigh"` and `"max"` are for the hardest problems.

A Python SDK request for a very hard problem passes the following argument to `client.messages.create`:

```python
output_config={"effort": "max"}
```